A leaked handle such as a `basket_id` does not affect a Model Context Protocol (MCP) server that checks `(handle, auth_context)` on each call. In that design the ID names a resource, as a GitHub PR number or a Google Doc ID does, and the request's authentication decides who gets access. This is the posture that SEP-2567, the sessionless MCP proposal created on 2026-03-11, recommends for servers that authenticate their callers.